**Troubleshooting: reading `inference_hooks_not_checked_reason` in the Compliance API activity feed**

*Symptom.* A report built on `GET /v1/compliance/activities` labels every Claude project upload or update "checked by Inference hooks" whenever the field `inference_hooks_not_checked_reason` is missing, and the count looks too high.

*Where the field appears.* Among the project document activities, two types carry it as an optional field. The first is `claude_project_document_uploaded`, written when a document is uploaded to a project. The second is `claude_project_document_updated`, written when a document's content is replaced in place. Both types require `claude_project_document_id` and `claude_project_id`, and both have an optional `filename`. The upload type can also include `purview_sensitivity_labels`.

*What the field says.* It gives the reason that a document, or a document's new content, was stored without a verdict from the Inference hooks endpoint. The possible values are `"circuit_breaker_tripped"`, `"failed_open"`, `"unspecified"` and null.

*Cause.* The report treats absence as proof. Content that was checked does leave the field out, but a missing field does not show that any check ran. Four other situations also leave it absent:

1. Shadow mode was in use.
2. The Inference hooks rollout percentage excluded this content.
3. No check applies to the upload.
4. The record was written before the field existed.

*Fix.* Use a reason value as a positive sign that content was stored with no verdict, and list those records by document ID and project ID. For records without the field, drop the "checked" label and report only that no reason was recorded.